Claude Managed Agents sessions, the agent instances that run inside environments, are in beta and carry the beta header `managed-agents-2026-04-01`. The beta status holds on each supported platform: the Claude API, Amazon Bedrock, Claude Platform on AWS and Claude Models on Google Cloud (Anthropic managed). Amazon Bedrock needs extra care. Most standard session samples must be changed there, some parts don't apply, and Claude Managed Agents for Amazon Bedrock is the documentation to read first.